After `ant auth logout`, `ant` CLI commands stop using the active profile. Separately, the `--profile` flag has no effect on `ant beta:worker` commands. For a developer using a self-hosted Claude Managed Agents server, both behaviors mean that a request can land at `api.anthropic.com`, along with any key, secret, or other data inside it, although the server's profile was passed or activated. The exposure exists when one environment variable is missing from the terminal, `ANTHROPIC_BASE_URL`, which should hold the server's URL.